Knowing about specific patents factors into willfulness if a company goes ahead without further counsel review, and a note saying so belongs at the end of every freedom-to-operate triage memo from the ip-legal plugin in Anthropic's claude-for-legal repository. Recommended next steps sit alongside it, plus the non-lawyer gate when the user is not a lawyer. The memo carries a role-dependent work-product header and is saved in the matter folder or practice outputs folder, as the fto-triage skill directs.